**Q:** Here's my theory on why trimming prompts sometimes saves nothing on the Claude API: the model was skipping those lines anyway. So I should check transcripts and cut the rules it really acts on. Sound right?

**A:** That theory covers only part of the evidence. One measured case counted which instructions in an agent's opening prompt were followed. A forced-reasoning ritual was ignored completely, which fits your idea. A plan-file instruction, however, was obeyed in 17 of 20 runs. Deleting all of it, obeyed and ignored alike, saved nothing, because per-run cost was bound by turn count and context growth. Compliance shows that an instruction has an effect on behavior; whether that effect carries cost is something you measure on your own eval.